Kofi is a backend developer who keeps his service's design notes and working rules in a Claude Cowork workspace. He switches to Claude Code to start on the implementation and looks for that workspace, without success.

The explanation lies in which version of projects he uses. Projects come in a classic version and a new version, which is in beta. Classic projects aren't available in Claude Code, and Kofi's workspace is a classic one. The new version of projects (beta) works in Claude Code where it's turned on.

To work with a project inside Claude Code, Kofi needs the new version, and it must be turned on. There is a trade-off if teammates are involved: projects on the new version (beta) can't be shared, while classic Cowork projects can be shared on Team and Enterprise plans.